Bucket checks in Enterprise Frontier Safeguards (beta) are run by Anthropic on customer-owned storage, the customer's own bucket, at two points. One check comes before a workspace first uses the bucket. Another runs once a day for each bucket that a workspace uses or that shows as **Draining** (used by a workspace before, by none now). The daily check has a limit: it can pass while the bucket's IAM roles for Transcripts and Safety Cases fail.